**I'm pretty new to our marketing stack and honestly get lost in dashboards. My colleague says Insider MCP means I wouldn't need to write queries either. Is that true?**

Your colleague is right, going by the Insider One plugin listing in the Claude marketplace. The listing describes Insider MCP as designed for enterprise use and says it allows teams to explore data, retrieve insights and query platform objects without navigating dashboards or writing custom queries. You ask in natural language instead, and the question runs against the Insider One CDP and APIs with read-only access.